A junior lawyer has just installed a regulatory monitoring plugin and goes straight to adjusting which agencies it follows, skipping the initial setup.

The customize skill of the regulatory-legal plugin, in Anthropic's claude-for-legal repository, checks for this. Its first step tells Claude to read the plugin config at `~/.claude/plugins/config/claude-for-legal/regulatory-legal/CLAUDE.md` and the shared `~/.claude/plugins/config/claude-for-legal/company-profile.md` one level up. When the plugin config is missing or still holds `[PLACEHOLDER]` values, there is no profile to adjust, so Claude is to say:

> You haven't run setup yet. Run `/regulatory-legal:cold-start-interview` first — customize is for adjusting a profile you already have.

The lawyer's next step is therefore the cold-start interview, which builds the watchlist and policy index. After that, `/regulatory-legal:customize` has real values to work with.